**How do I tell which workflow run an event belongs to?**

*New to Claude Managed Agents. Several runs are going in one session and the events are mixed together. Is there an ID, and can it be missing?*

Use `workflow_run_id`. In Claude Managed Agents (beta), every `workflow_run.*` event includes it, with a value of the form `wrun_…`. A workflow run is one execution of a program the agent wrote to run many agents. The field is `workflowRunId` in Java, `workflowRunID` in PHP, and `WorkflowRunID` in C# and Go.

It's `null` in just one case: a `workflow_run.error` event when no run was created. That empty value appears as `None` in Python and Rust, `nil` in Ruby, `Optional.empty()` in Java, and `""` in Go.